**Q: What's the YAML for a Claude Code skill that runs a security script on Bash calls?**

Define a `PreToolUse` hook with a `Bash` matcher in the skill's frontmatter:

```yaml
---
name: secure-operations
description: Perform operations with security checks
hooks:
  PreToolUse:
    - matcher: "Bash"
      hooks:
        - type: command
          command: '"${CLAUDE_PROJECT_DIR}"/scripts/security-check.sh'
---
```

The command runs the security validation script `scripts/security-check.sh` from the directory the session started in, which is what `${CLAUDE_PROJECT_DIR}` stands for. The double quotes around the placeholder follow the rule for shell form. The hook doesn't run until you or Claude invoke the skill. A subagent uses this same format in its own YAML frontmatter.